**Do many tool calls in one turn break the cache?**

Not necessarily. On the Claude API, ten back-to-back `tool_use` blocks count as a single position, and their run of `tool_result` blocks counts as one more. The risk begins when one turn adds more than 20 positions by that counting. The system may then fail to find the cache entry written earlier. Workloads with turns that large should place explicit `cache_control` breakpoints on blocks and not depend on automatic caching, which is the top-level `cache_control` field. The limit involved is the 20-block lookback window.